**`Anthropic::GoogleCloudClient`: setup checklist?**

*Saw this class in the Ruby SDK. What's it for, what do I install, what do I configure?*

`Anthropic::GoogleCloudClient` is the Anthropic Ruby SDK's client for Claude Models on Google Cloud (Anthropic managed). It is in beta.

The class ships in the main `anthropic` gem and needs the `googleauth` gem, so install both. For configuration, provide a workspace ID, either by setting the `ANTHROPIC_GOOGLE_CLOUD_WORKSPACE_ID` environment variable or by passing `workspace_id:` to the constructor:

```ruby
client = Anthropic::GoogleCloudClient.new(workspace_id: "your-workspace-id")
```

Don't confuse it with `Anthropic::VertexClient`, which serves Claude Models on Google Cloud (Google managed), a separate offering that the Ruby SDK also supports.